Giving the Claude Office add-in direct cloud access means provisioning it against one of four options, which are Vertex AI, Bedrock, Azure AI Foundry and an LLM gateway. A plugin in the Claude marketplace on claude.com handles this provisioning for any of the four. That plugin is named Claude for Microsoft 365 Install, and its listing carries an "Add to Claude" link.